Sessions started by the runs of a scheduled task disappear when that task is deleted, and the Compliance API's Activity Feed shows no event for the task deletion. Task creation and edits go unrecorded in the feed as well. An inventory of tasks is unavailable too, since none of the Compliance API endpoints returns a list of them. These limits apply to both Cowork scheduled tasks and Claude Code cloud scheduled tasks.